**Q: Is there a measured number for how quickly audio starts when Claude's stream is piped into ElevenLabs one sentence at a time?**

Yes. In the sample run of the Claude Cookbook notebook "Low latency voice assistant with ElevenLabs" (published November 24, 2025), sentence-by-sentence streaming gave a time to first audio of 1.48 seconds. The Python code started the timer just before the streaming request to Claude and stopped it when the first audio chunk arrived from ElevenLabs text-to-speech:

```python
sentence_streaming_time_to_first_audio = first_audio_time - start_time
```

The notebook's code for this step uses `claude-haiku-5-5` with `output_config={"effort": "low"}` and the ElevenLabs model `eleven_turbo_v2_5`. The reply was "Hello! It's nice to meet you. How can I help you today?" The figure comes from that one sample run and doesn't include speech-to-text transcription time.